A Claude Code session that opens in the wrong project can be the result of a corporate launcher moving to another directory, because the starting directory is the one Claude Code works in. This can happen when the launcher enters a namespace or sandbox that resets the working directory. From inside that sandbox and ahead of `exec`, the script has to return to where it began, and it has to re-export its inherited variables verbatim if the environment was reset too. Both duties belong to launchers configured with `CLAUDE_CODE_PROCESS_WRAPPER`, available from v2.1.208 and ignored on Windows.